Is your model ID among these twenty? Mythos has `claude-mythos-preview`, `claude-mythos-5`, `claude-mythos-5-1` and `claude-mythos-5-2`. Fable has `claude-fable-5`, `claude-fable-5-1` and `claude-fable-5-2`. Sonnet contributes `claude-sonnet-4-6`, `claude-sonnet-5`, `claude-sonnet-5-5` and `claude-sonnet-5-6`, and Haiku adds `claude-haiku-4-5-20251001` and `claude-haiku-5-5`. From Opus come `claude-opus-4-5-20251101`, `claude-opus-4-6`, `claude-opus-4-7`, `claude-opus-4-8`, `claude-opus-5`, `claude-opus-5-5` and `claude-opus-5-6`. All of them are listed as supporting the Claude Messages API tool loop with thinking, in which Claude thinks before a tool call and your code sends back the result.